Reporting a user suspected of infringing one's copyright, learning how Anthropic handles governmental requests for user information, and finding out about privacy rights requests related to Anthropic's training data are three separate needs. Each has an article of its own at privacy.claude.com. They appear in Consumers, the Anthropic Privacy Center collection for Claude Free, Pro and Max plans.